Stopping a Bash command that contains `rm -rf` before it executes, and telling Claude why, takes the return value shown below from a callback in a Claude Agent SDK application. Commands that pass the check should get `{}` instead. An empty result is not an approval: it records no decision, and the usual permission flow still handles the command. The callback that returns these values is registered as a programmatic `PreToolUse` hook, and the shape is the same in TypeScript and Python.

```json
{
  "hookSpecificOutput": {
    "hookEventName": "PreToolUse",
    "permissionDecision": "deny",
    "permissionDecisionReason": "Destructive command blocked"
  }
}
```